Kenji's support dashboard extracts session IDs from request URLs with a regular expression so that agents can find traces for a Managed Agents session. The pattern breaks on nested paths and misses newly created objects.

The Anthropic SDK puts those IDs on its OpenTelemetry spans. Every SDK span for a request has an `anthropic.<resource>.id` string attribute for each ID in the request's path, plus one for the ID of an object that the method creates. The attribute's name comes from the path, in the singular.

For example, the span `anthropic.sessions.threads.retrieve` covers `GET /v1/sessions/{session_id}/threads/{thread_id}`. That path holds two IDs, which appear as `anthropic.session.id` and `anthropic.session.thread.id`. On `anthropic.sessions.resources.add`, the attribute `anthropic.session.resource.id` holds the ID of the new resource. Kenji replaces the regular expression with a filter on these attribute names.